**Fetching organization token usage from a start date**

To see how many tokens an organization has used since September 1, 2026, an Admin API key or a key with the `read:analytics` scope is enough, together with a start time:

```bash
curl -G https://api.anthropic.com/v1/organizations/analytics/usage \
    -H 'anthropic-version: 2026-10-21' \
    -H 'anthropic-beta: analytics-usage-cost-2026-08-24' \
    -H "Authorization: Bearer $ANTHROPIC_API_KEY" \
    -d 'starting_at=2026-09-01T00:00:00Z'
```

The key travels in the `Authorization: Bearer` header, and `starting_at` is the inclusive start of the range. This is the smallest call to the Claude API's Get Token Usage By Dimension endpoint, which is in beta and unavailable to organizations with HIPAA readiness enabled.